`allowedPluginMarketplaces` changed for private repositories in Claude Desktop v18.57950.1 (2026-12-08), in third-party (3P) deployments. A plugin marketplace in a private repository that has a credential and installs automatically no longer needed a commit SHA, and it followed the newest version. Entries of this kind that administrators had already marked automatic started to install after the update.